**We're about to expand Claude Code from a pilot team to all of engineering. I figured token usage depends only on what people type, so our huge repo shouldn't matter for cost. Right?**

No, the size of the codebase affects how many tokens Claude Code uses. As a repository grows, defaults tuned for smaller projects can fill the context window with instructions and file reads that have nothing to do with the task, which costs tokens and degrades Claude's performance. Scoping settings such as per-directory CLAUDE.md files and `Read` deny rules for build output keep Claude on the relevant code. You can also set spend limits ahead of the wider rollout. The Claude Code guide "Manage costs effectively" covers both the effect of codebase size on token usage and how to set those limits.